**Q: What counts as the FLSA "regular rate" in the claude-for-legal wage-hour-qa skill?**

According to the wage-hour-qa skill, part of the employment-legal plugin in Anthropic's claude-for-legal repository, the regular rate under the Fair Labor Standards Act is not just the hourly wage. Citing 29 U.S.C. §207(e), the skill defines it as all remuneration for employment except the eight statutory exclusions in §207(e)(1)–(8). Anything not within those eight exclusions is in the rate.

As examples of excluded pay, the skill lists discretionary bonuses, gifts, premium pay, expense reimbursements, profit-sharing plans meeting the DOL regulations, stock options meeting §207(e)(8), and retirement or insurance contributions. The profit-sharing and stock-option examples carry conditions: the plans must meet the DOL regulations, and the options must meet §207(e)(8).